A mentor at a small-business workshop is asked two questions by a nervous founder: how long until anyone buys something, and whether she needs a data course before she can understand her own sales.

The mentor can cite what Anthropic's case study on Shopify reported about Sidekick, Shopify's Claude-powered commerce assistant. On timing, the case study said new entrepreneurs could achieve their first sales in days rather than weeks. On training, it said complex data analysis that once required technical training now happened through natural conversation with Sidekick. Both points are outcomes the case study reported, and the first is phrased as something new entrepreneurs could achieve. The founder would ask Sidekick about her sales in ordinary language and lean on its guidance while setting up the store.